# Which side wins a memory conflict

Self-hosted sandboxes in Claude Managed Agents (beta) give each session a local copy of every attached memory store. The worker, a process that you run, reconciles that copy with the store at each sync. Between two syncs the two sides can drift apart, because the agent works on local files while another session, or a person editing in the Claude Console, works on the store.

Drift on one side only is routine. A *conflict* arises when the same memory has changed on both sides since the previous sync, and removing a memory is treated as a change like any other. For stores attached with `access: "read_write"`, the worker decides the outcome when it next syncs. Three combinations have a defined result.

The first is a double edit. The store holds a newer version and the agent has modified the file. The worker writes the store's version over the file, and the agent's work on it is gone.

The second pairs an update in the store with a deletion in the sandbox. The worker restores the file from the store's version, so the agent's deletion has no lasting effect.

The third reverses those roles: the memory was deleted in the store while the agent modified its file. Here the sandbox prevails. The worker creates the memory again from the local file, and whoever deleted it from the store finds it back.

Two patterns summarize the three cases. Where one side deleted and the other edited, the edited content survives, whichever side it is on. Where both sides edited, the store's content is kept. It follows that "the store always wins" is an inaccurate rule, because a deletion in the store loses to a local edit.